**How do I lock one agent in Claude Managed Agents to US infrastructure while the workspace default stays global?**

Pin the geography on the agent itself. Set `inference_geo` to `"us"` in that agent's model configuration, and model requests for sessions running the agent are served from US-based infrastructure. `inference_geo` is the data residency setting for where model inference runs, and it accepts `"us"` or `"global"`.

Your other agents are unaffected as long as they have no pin, because an unpinned agent follows the workspace's default inference geo on each request. A pin to `"us"` prices the model requests in that agent's sessions at 1.1x the standard rate. Data residency for Managed Agents is available with select models on the Claude API and on Claude Platform on AWS.